**We've wired up plenty of OAuth integrations. How does the Zoom plugin suggest splitting the work between UI, backend and callback for Team Chat?**

The in-app web flow, which the Zoom plugin's Team Chat OAuth setup example (in anthropics/knowledge-work-plugins) recommends for browser demos, begins when the user clicks **Connect Zoom User** in your UI. Your backend responds with the authorize URL, `https://zoom.us/oauth/authorize`, together with a generated `state` value. The browser is then redirected to the Zoom consent screen. When Zoom calls back, the callback route has two jobs: it validates `state`, and it exchanges the authorization `code` at `https://zoom.us/oauth/token`. Token storage and the redirect back to the app follow.